**Verifier verdicts in the fact-check workflow**

Verifier agents form the second stage of the Claude Cookbook's fact-check, a Claude Code dynamic workflow (a script that orchestrates subagents) with one verifier per claim. Each returns one of three verdicts as structured output:

- `"confirmed"`: a source document directly supports the claim, and the supporting line is quoted.
- `"contradicted"`: a source document conflicts with the claim, so the verifier quotes the conflicting line and states the correct figure.
- `"unverifiable"`: no source document covers the claim.

The prompt requires verifiers to quote the exact lines they relied on.